**Questions and answers: integration risk in the Deal Desk seed memory**

*What rule does the Brightline Motion entry set?*
The entry, part of the Deal Desk workshop sample for Claude Managed Agents, states its lesson in these words: "integration risk is the silent killer. Any target with bespoke internal systems gets an integration-complexity score BEFORE LOI. Weight this heavily." LOI stands for letter of intent. The scoring therefore has to happen ahead of signing, and it is meant to count heavily in the assessment of an acquisition target.

*Why must the score come before the letter of intent?*
The story in the entry shows what a late discovery costs. The acquirer had already signed the LOI when the deal fell apart at the confirmatory stage. Work to integrate ERP (enterprise resource planning) and MES (manufacturing execution system) software was scoped at six months, but vendors quoted 14 to 18. With that overrun the synergy case, the benefit expected from merging the companies, disappeared, and the abandoned deal left a dead-deal cost of $1.8M.

*Was Brightline Motion a real company?*
No. The workshop's README says that all companies and financials are fictitious. Brightline Motion is an invented robotics integrator, and the 2025 deal that the acquirer abandoned is made up as well.

*Where is the entry, and what reads it?*
It lives at `production-ready-agent/seed/memories/brightline.md` in anthropics/cwc-workshops, an Anthropic repository on GitHub. It is a seed memory entry, one of the prior-deal lessons that the Deal Desk coordinator agent reads from a memory store. That coordinator leads a multi-agent research team for mergers and acquisitions and emits a graded investment thesis.